**Q: We audit our federation rules by listing each one's workspaces through the Claude API. I've been treating that list as the complete picture of where a rule applies. Is that safe?**

Not for every rule. The List Federation Rule Workspaces endpoint (`GET /v1/organizations/federation_rules/{federation_rule_id}/workspaces`) returns explicit per-workspace enablements and nothing else. Two kinds of rule need an extra look: a rule with `applies_to_all_workspaces`, and a rule with a legacy single `workspace_id`. For those, the information is in fields on the federation rule itself. Have your audit read `applies_to_all_workspaces` and `workspace_id` from the rule in addition to this list, before it concludes where the rule applies.